**I've always called REST APIs from Java by assembling JSON strings and parsing whatever comes back. Do I have to do that for the Claude API too?**

Not with the Anthropic Java SDK, which uses typed objects in both directions. You build an instance of a `Params` class that describes the request, hand it to the matching client method, and receive the response already deserialized into a Java class. For Messages, the input type is `MessageCreateParams` and the output type is `Message`:

```java
AnthropicClient client = AnthropicOkHttpClient.builder()
    .fromEnv()
    .build();

MessageCreateParams params = MessageCreateParams.builder()
    .maxTokens(1024L)
    .addUserMessage("What is a monad?")
    .model(Model.CLAUDE_OPUS_5_6)
    .build();

Message message = client.messages().create(params);
```

The call `client.messages().create(...)` sends the request, and `message` holds the parsed response.